Priya builds an internal dashboard with a small preview panel that shows just ten of a role's permissions. At the moment she downloads everything and throws most of it away in the browser.

The Claude API endpoint List Compliance Role Permissions lets her cap the result count with the optional `limit` query parameter, a number. When `limit` is omitted, the maximum number of results is 500. The smallest allowed value is 1 and the largest is 1000, so 10 suits her panel:

```bash
curl "https://api.anthropic.com/v1/compliance/organizations/$ORG_UUID/roles/$ROLE_ID/permissions?limit=10" \
    -H 'anthropic-version: 2026-10-21' \
    -H "Authorization: Bearer $ANTHROPIC_COMPLIANCE_API_KEY"
```

For her full export, she can raise `limit` to 1000 and fetch any remaining records on later pages.